**Q: Scoping engineering work for Linked billing: which customer-facing parts are ours to build, and which aren't?**

Three customer actions fall outside your product: approving your app, setting any spend cap for it, and unlinking it. In Linked billing (in beta on the Claude API), where a customer's Claude organization pays for your app's usage, all three happen on Anthropic's pages. Anthropic also emails the customer about the connection.

That leaves two jobs on your side. Your product and support teams should be able to walk customers through these steps, since customers will be using pages that you don't host. Your engineers should plan for what the app can't see, because these actions take place away from your product.